`restart` is the first thing to look for in `tool_use.input` when handling a call to the Claude API's bash tool (`bash_20250124`). An input of `{"restart": true}` means the application resets its shell session and returns a confirmation string. Any other call has the shape `{"command": "<string>"}`. That string is untrusted model output, so it runs in an isolated environment such as a container, a VM or a restricted user, and the result sent back to Claude combines stdout and stderr.